**Q: I do all my work in the shell. Is Claude Code in the terminal under our BAA once the HIPAA configuration is applied?**

Yes, on two conditions. In a Claude Enterprise organization with the HIPAA configuration applied, Claude Code in the terminal is available to members whose seat includes Claude Code. The Business Associate Agreement (BAA) covers such a session as Claude Code (local mode) when:

1. You sign in with your Claude Enterprise account.
2. Claude Code connects directly to Anthropic, not through a cloud provider or a gateway.

Check how your terminal setup signs in and connects before you use it with protected health information (PHI). A session routed through Amazon Bedrock or an LLM gateway, for instance, runs without the HIPAA configuration and isn't covered.